Child resources that are still attached are one example of state that can block a Compliance API request. The request is at odds with the resource as it stands, so the order of work is fixed: change the state, such as by detaching the children, and then try the request again. Repeating the call before that step is not the fix. The API reports this kind of failure as 409 Conflict.